Late in the month, Tobias starts getting messages from analysts at his consulting firm saying Claude has stopped working for them mid-project. He keeps a running list of complaints in a note, but he suspects other people are stuck and saying nothing.

The Usage page in Claude Enterprise's Organization settings replaces that list. Its "Blocked by a spend limit" view shows who is blocked right now, who is near their limit, and the member-days lost this month. The page also reports time at limit, both for all members and for the top 10% by spend. A spend limit is the cap an admin sets on how much can be spent and by whom. With these figures Tobias can tell where the limits are working as he intended and where the firm's most engaged members may need more headroom.